Sales reps at a roofing supplier each have their own login to the company's customer database, but the follow-up assistant that a developer built for them acts through one shared account. Every note it files shows the same author, and her stopgap is to paste a rep's token into the opening message of each run.

Claude Managed Agents, in beta behind the `managed-agents-2026-04-01` header, has a feature for this called vaults. Vaults handle authentication by letting a developer register per-user credentials when creating sessions. A session is a stateful resource in which the agent does its work, so the fit is direct: when the app creates a session for a given rep, it registers that rep's credentials at that point. The token no longer needs to travel inside the message text, and each session is set up with the credentials of the person it serves.